`CLAUDE_CODE_SKIP_MODEL_ACCESS_MEMORY` is a Claude Code environment variable for sessions on Amazon Bedrock and Google Cloud's Agent Platform. On those providers, Claude Code runs startup model checks, and it remembers on the local machine which models your account turned out to be unable to invoke. That record lasts for up to a day. A value of `1` turns the memory off. The variable requires Claude Code v2.1.285 or later.

```bash
export CLAUDE_CODE_SKIP_MODEL_ACCESS_MEMORY=1
claude
```